**Q: Can I close this ticket as "no effect"? The Claude API change I tested moved latency by less than my baseline wobbles between runs.**

Close it as "can't tell", which is a different finding. When the measured difference is smaller than the run-to-run noise (the gap between two runs of the unchanged setup on the eval), the test could not resolve whether the change helped, hurt or did nothing.

Suppose two runs of your current Claude API setup differ by half a second and the change came in 0.2 seconds faster. An effect may exist underneath that variation, so "no change" claims more than the data shows. "Can't tell" is a legitimate result to report, along with how many tasks and runs stand behind it.